**Code that keeps getting rewritten**

If the same code is written again and again, or a task needs deterministic reliability, that code can be bundled with a skill. The benefits are token efficiency, deterministic behavior, and the option of running the code without loading it into context. One caveat applies: Claude may still have to read it in order to patch it or adjust it to a specific environment. The skill-creator guide in Anthropic's financial-services repository puts such code in the skill's `scripts/` folder, as with `scripts/rotate_pdf.py` for rotating PDFs.